**Q: We're refactoring our Ruby agent from manual `next_message` steps to an `each_message` block. The `feed_messages` call moves inside the block. Does anything change?**

Yes, its location matters. In the Claude API's Ruby SDK tool runner (beta), calling `feed_messages` between `next_message` calls does not take over message history. The same call from within an `each_message` or `each_streaming` block does. Reassigning `runner.params[:messages]` inside either block has that effect too.

Taking over means that the runner doesn't append that turn's assistant message or tool results, and keeping the conversation valid becomes your job. After the refactor, add the assistant message and a tool result yourself if the turn should count. Modify state only conditionally so that the loop can exit when there are no tool calls, and bound it with `max_iterations`.